A software startup's founder pays for ads on three platforms and suspects that one of them is not earning its keep. He wants a single view that puts each platform's spend beside the money his sales team actually won.

One command in the Windsor.ai for CRM & Pipeline plugin, available in the Claude marketplace, produces that view:

```
/ad-spend-to-revenue
```

It shows ad spend per platform next to the leads, deals and won revenue that the CRM (customer relationship management system) attributes to that platform. It adds two measures: cost per lead and return on ad spend. The attribution comes from the CRM, so the founder is reading spend against what his own sales records credit to each platform. He can compare the three platforms on return on ad spend to test his suspicion.